**Q: How do I figure out what network access a new agent needs with openshell-policy, and what do grow, promote and shrink mean?**

Use the Discover (staging) phase of the `openshell-policy` quickstart in anthropics/claude-quickstarts, which asks what an agent needs. Proposals are on there: a blocked agent proposes a rule, and the rule is approved only if the policy with it added still proves inside the ceiling, the signed maximum for that kind of agent. That step is called grow. Promote and shrink turn what sessions used, and what they stopped using, into a diff of `policy.yaml` that a person reads and merges. A promoted policy must prove inside the ceiling. A shrunk policy must prove inside the previous policy and the ceiling.